**Q: Someone on my team built a skill in claude.ai for their own use. As an Owner, I assumed I could only see things the organization uploaded. Is their skill visible to me at all?**

It is. In a Claude Team or Enterprise organization, the **Inventory** tab of **Plugins & skills** (or the **Plugins** page) in **Organization settings** also lists what members created for themselves, with **Member** shown in the **Source** column.

Select the row to open the item's page. For a plugin or skill that a member created for themselves, that page tells you who created it, who they've shared it with, and whether there is any request to publish it.